**Running eslint from a Claude Code hook on every platform**

To run eslint from a Claude Code command hook on Windows, macOS, and Linux alike, call `node` with the tool's script path: `"command": "node", "args": ["${CLAUDE_PLUGIN_ROOT}/node_modules/eslint/bin/eslint.js"]`. It works on Windows because `node.exe` is a real binary. What npm, npx, and eslint place in `node_modules/.bin` there are `.cmd` and `.bat` shims, which need a shell. Setting `args` puts a hook in exec form, where no shell exists and `command` has to be a true executable. Calling a shim by name requires shell form, meaning `args` is left out.